**Where the Java MCP weather server's JAR comes from**

Before Claude for Desktop or a Java client can start the Spring AI weather server, a Model Context Protocol (MCP) example written in Java for protocol version 2025-11-25, the JAR file has to exist. Look for `mcp-weather-stdio-server-0.0.1-SNAPSHOT.jar` in the project's `target` folder. If it is not there, the project still needs to be built, and the command that produces it is:

```bash
./mvnw clean install
```